Dates, remote currency, global workers and a remote contractor eligibility questionnaire each have a tool named for them when Claude is connected to BambooHR. The exact names are `calculate-date`, `convert-remote-currency`, `get-bhr-global-worker` and `get-remote-contractor-eligibility-questionnaire-schema`. All four are shown in the tool list on the BambooHR page of the Claude marketplace, at claude.com/marketplace/plugins/bamboohr.